Tomasz administers his own Windows workstation. His agent's sandbox has warned him that a credentials folder remains readable through a permission the sandbox wrote on an earlier run, and he wants that permission gone.

Anthropic Sandbox Runtime (srt) on Windows (alpha) puts the removal command in the reported item's `reason`. It must be run as the object's owner or from an elevated prompt, and it depends on the item's `entry` field. For an `explicit` entry, which sits on the object itself:

```
icacls "<path>" /remove:g "*<sandbox group SID>"
```

For an `inherited` entry, a copy handed down from a directory above:

```
icacls "<path>" /inheritance:e
```

In the inherited case srt has already rewritten the directory the entry came from, so only the copy on the object is left. After either command, Tomasz runs the profile read grant again:

```
srt-win profile grant
```